A warehouse reconciliation agent on Claude Opus 5.5 used to post a status note at most steps. Then the developer raised the effort setting and pointed the agent at a job needing dozens of consecutive lookups, and the status line began sitting unchanged for long stretches.

Both changes explain the symptom. The notes are progress updates, the short messages Claude writes between tool calls, shown on the Messages API with `thinking.display` set to `"updates"` and the `thinking-display-updates-2026-08-18` beta. On supported models such as Claude Opus 5.5, higher effort brings fewer updates, and so do long chains of tool calls.

The first remedy is the system prompt, which can state when updates are wanted, for instance before the first tool call and at the end. If a turn stays silent anyway, the app can count the quiet steps and send a turn-scoped system message requesting an update.